**How long a mod hook can wait on the mods API**

Waiting on mods API calls usually doesn't count against a Claude Code mod hook's own execution time, but two events put a separate ceiling on that waiting. Ten seconds per event is the allowance for `plugin.register`, and from Claude Code v2.1.326 onward a `$.ui.ask` call doesn't draw on it. Thirty seconds per event is the allowance for `ui.render`, a limit that also begins with v2.1.326. A hook that exceeds a time limit is skipped.